**Organization settings and sign-in completion messages in Claude Code**

These five Claude Code messages belong to the authentication errors:

- `Scheduled tasks are off for your organization`
- `Routines are off for your organization`
- `Your organization's settings need an update`
- `Couldn't load your organization's settings. Check your connection`
- `Restart Claude Code to finish signing in`

Four of them mention the organization and only the last mentions signing in, yet all share the authentication class. That holds for the CLI, the Desktop app and cloud sessions.